# Security review checklist for an MCP Events webhook deployment

MCP Events (`io.modelcontextprotocol/events`, in Beta) can deliver upstream events by webhook: the client registers a callback URL with `events/subscribe`, and the server POSTs events to it. A reviewer should be able to answer yes to each question below.

**Transport**

- Are deliveries signed? Webhook deliveries carry HMAC signatures that follow Standard Webhooks.
- Is the callback URL `https`? That scheme is required.
- Does the server verify the endpoint before it delivers anything there?
- Does the server validate destination IP addresses? This check prevents SSRF (server-side request forgery).

**Authorization**

- At subscribe time, does the server confirm that the principal may subscribe with these particular arguments?
- At delivery time, does it check the permission again?
- When access is revoked, does it terminate the subscription?
- Do the agent's follow-up tool calls pass through normal MCP authorization? The arrival of an event never grants an agent permission to act.

**Content**

- Does the client handle payloads as untrusted data? Payloads originate in external systems and can carry prompt injection. This holds for a signed webhook delivery as it does for any other event.
- Are payloads sanitized or sandboxed before any model reads them? The client should treat them the way it treats tool results.

The authorization and content questions apply equally to the poll (`events/poll`) and push (`events/stream`) delivery modes. Only the transport group is specific to webhooks.